**We use AWS for one product and Google Cloud for another. Which string identifies Claude Fable 5.1 on each?**

On Google Cloud, use `claude-fable-5-1`. It applies to Claude Models on Google Cloud in both the Google managed and the Anthropic managed form. On AWS, the ID depends on which offering you call:

- Claude Platform on AWS: `claude-fable-5-1`
- Amazon Bedrock: `anthropic.claude-fable-5-1`
- Amazon Bedrock (bedrock-runtime): `global.anthropic.claude-fable-5-1`

The Claude API and Microsoft Foundry also take the plain `claude-fable-5-1`. Only the two Bedrock offerings add a prefix, so being on AWS does not by itself mean that you need `anthropic.` in front. Check whether the product goes through Bedrock, bedrock-runtime, or Claude Platform on AWS.